An engineer who joins a company already running Claude Managed Agents on a self-hosted basis may not need to ask Anthropic for anything. If she is a member of the Claude Console organization that holds access, signing in to the Claude Console and switching into that organization is enough. Where none of her organizations has access yet, the people to contact are the Anthropic account team, who take requests for self-hosted Claude Managed Agents.